# Briefing: Preview Tools and Init Options in the Zoom Video SDK for Web

**Scope.** This briefing covers setup features of the Zoom Video SDK for Web, as listed in the API reference of the partner-built Zoom plugin for Claude. They fall into two groups: static methods on the `ZoomVideo` module, and options passed when the `VideoClient` is initialized.

**Feature support.** `ZoomVideo.checkFeatureRequirements()` reports which features are supported. Its `SupportFeatures` result names the browser or platform in the string `platform`, lists supported features in `supportFeatures`, and lists the unsupported ones in `unSupportFeatures`. Both lists are arrays of strings.

**Devices, previews and assets.** Media devices are enumerated by `getDevices(skip?)`, which resolves to a `MediaDeviceInfo[]`. Local tracks for preview come from `createLocalVideoTrack(id?)` and `createLocalAudioTrack(id?)`. SDK assets can be preloaded with `preloadDependentAssets(path?)`. Every parameter in this group is optional.

```typescript
ZoomVideo.preloadDependentAssets();
const devices = await ZoomVideo.getDevices();
const videoTrack = ZoomVideo.createLocalVideoTrack();
const audioTrack = ZoomVideo.createLocalAudioTrack();
```

**Initialization options.** The `InitOptions` interface holds four booleans, none of them required:

```typescript
interface InitOptions {
  patchJsMedia?: boolean;
  webrtc?: boolean;
  enforceMultipleVideos?: boolean;
  stayAwake?: boolean;
}
```

The reference makes a recommendation for one of them: set `patchJsMedia`, which patches JS media, to `true`. Turning on `webrtc` enables WebRTC mode for HD. Multi-video mode is forced by `enforceMultipleVideos`, and `stayAwake` keeps the screen from going to sleep.